A logistics company runs a nightly job in which an assistant summarizes delayed shipments. A teammate keeps tuning the assistant's instructions, and the job's owner wants production to stay on the wording he tested while staging picks up every edit.

Agents in Claude Managed Agents are versioned, and the `agent` parameter on session creation decides which version a session uses. A string shorthand such as `"agent_abc123"` resolves to the latest version, which suits staging. An object of the form `{type: "agent", id, version}` pins one specific version, which suits production. In the TypeScript SDK, with `agent` being the agent object at the tested version:

```ts
// Staging: latest version
const staging = await client.beta.sessions.create({
  agent: agent.id,
  environment_id: environmentId,
});

// Production: pinned version
const production = await client.beta.sessions.create({
  agent: { type: "agent", id: agent.id, version: agent.version },
  environment_id: environmentId,
});
```

The owner stores the tested ID and version number together and passes both each night.